`jwks` is a nested object within the `BetaFederationIssuer` that the Claude API's beta Get Federation Issuer endpoint returns for a registered external OIDC identity provider. In the endpoint's example response, `jwks` has a `type` of `"discovery"` and two further fields, `ca_cert_pem` and `discovery_base`, both shown with placeholder values:

```json
"jwks": {
  "type": "discovery",
  "ca_cert_pem": "ca_cert_pem",
  "discovery_base": "discovery_base"
}
```